One button in a home-renovation planner asks Claude for a complete house plan and displays the text as it comes in. The developer wants that call to wait through any pause, however long, and wants the planner's other calls left exactly as they are.

By default, the Anthropic Python SDK fails a started stream once 5 minutes pass with no data. The limit for one streaming request changes when `timeout` is passed to `with_options()`, and the value `None` removes it entirely:

```python
stream = client.with_options(timeout=None).messages.create(
    max_tokens=1024,
    messages=[{"role": "user", "content": "Plan a whole-house renovation."}],
    model="claude-opus-5-6",
    stream=True,
)
```

Putting `timeout` on the `Anthropic(...)` client would reach further than intended. A client-level value changes the limit for non-streaming requests too, which is 10 minutes by default, so the per-request form suits this button.